**What should I gather before opening the Request higher limits form?**

*Claude Models on Google Cloud (Anthropic managed). I'd like to collect everything from my team in one pass.*

The form, reached from the Claude Console's **Rate limits** page, has five parts, and all of them are required:

* **Which models?**: the models that need more capacity.
* **Peak tokens per minute**: one figure for **Input** and one for **Output**.
* **What are you building, and why do you need higher limits?**: your use case and reason. Ask for a higher monthly spend cap here if you need one.
* **Expected monthly spend**: whole US dollars.
* **Contact email**: a single address for the reply.

Organizations with HIPAA readiness, a zero data retention arrangement, or customer-managed encryption keys turned on can't use this form.